**Porting from the Claude API to `InvokeModel` on Amazon Bedrock. Same Claude Opus 5.6 model string?**

It changes. The Claude API, Claude Platform on AWS, Claude Models on Google Cloud and Microsoft Foundry all list `claude-opus-5-6`, and Amazon Bedrock is the exception. On the `bedrock-runtime` endpoint, which covers the `InvokeModel` and `Converse` APIs, send:

```text
global.anthropic.claude-opus-5-6
```

The leading `global` affects routing: it lets AWS route your requests worldwide. Keeping requests inside one geography requires that geography's prefix in its place. Don't assume that every prefix works, though. Claude Opus 5.6 might not take the one you want, so check which prefixes it accepts before you switch.